A finished slide deck, a completed spreadsheet, or a final written document at the end of an analysis is one kind of result that Anthropic had in mind for its demanding-reasoning model. Multistep deep research is another typical use, and so is an agent session that continues for hours. All three fit the purpose of Claude Fable 5.2, which is built for hard reasoning and long-horizon agentic tasks and is requested on the Claude API as `claude-fable-5-2`.